`first(...)` in the `jq` filter below narrows a Claude Messages API response to one text block. Reading from the inside out, `.content[]` walks the `content` array, `select(.type == "text")` keeps the blocks whose type is text, `first` takes the earliest of them, and `.text` returns its string. Selecting by `type` is needed because `content` is an array of blocks. The example assumes that `$response` holds the JSON reply:

```bash
echo "$response" | jq -r 'first(.content[] | select(.type == "text")).text'
```